**Reaching the identity provider through a forward proxy**

Where a Claude apps gateway has to reach its OpenID Connect identity provider by way of a forward proxy, it can route the requests it makes to that provider through the address in `HTTPS_PROXY` or `HTTP_PROXY`, and it respects `NO_PROXY` while doing so. The same requests can also be pinned to a direct connection. Both choices are made with `oidc.use_proxy` in `gateway.yaml`, where `false` means direct, on v2.1.227 or later.